**What belongs in the startup step of a program that calls Claude's project tag endpoints?**

Open every run by listing your organization's tag keys through the Admin API (project tags are in beta):

```
GET https://api.anthropic.com/v1/organizations/apps/project_tag_keys
```

A `404` error on this request means the run should stop there instead of going on to individual projects.

Also drop any `allow_any_value` setting that you saw in an earlier run. An organization owner can switch a tag key between **Predefined values only** and **Any value** at any time, so a value saved from last night may be wrong this morning. Don't store it between runs.